Something is off with a public library's subject-tagging job, and the developer who inherited it doesn't know where to begin. The job sends catalog entries to Claude through the Message Batches API, which processes many Messages requests asynchronously as one batch.

Five checks cover the common causes of unexpected behavior:

1. **Size.** The total batch request must not exceed 256 MB. An oversized request might return a 413 `request_too_large` error.
2. **Models.** Every request in the batch has to use a supported model.
3. **Identifiers.** Each request needs its own unique `custom_id`.
4. **Age.** Fewer than 29 days must have passed since the batch's `created_at` time, not its `ended_at` time. After that, results are no longer downloadable.
5. **Cancellation.** The batch must not have been canceled.

Working down the list, she finds that two editions of one book were given the same `custom_id`.